**`response` and `response_length` in Claude Code telemetry**

`response` is the attribute of Claude Code's `claude_code.assistant_response` OpenTelemetry event that holds the response text. By default it is redacted to `<REDACTED>`. Setting `OTEL_LOG_ASSISTANT_RESPONSES=1` includes the text, truncated at the content limit, which is 60 KB by default. If that variable is unset, `OTEL_LOG_USER_PROMPTS` controls the attribute instead. A companion attribute, `response_length`, gives the length of the response text in characters.

```bash
export OTEL_LOG_ASSISTANT_RESPONSES=1
```